# Design note: what the Rust MCP weather server declares and returns

The Rust weather server in the Model Context Protocol (MCP) tutorial for revision 2026-07-28 is built on the `rmcp` crate and exposes two tools, `get_alerts` and `get_forecast`.

**Declaration.** Name, version and capabilities come from the `ServerHandler` trait, whose `get_info` method produces a `ServerConfig`. This server enables the tools capability:

```rust
#[tool_handler(router = self.tool_router)]
impl ServerHandler for Weather {
    fn get_info(&self) -> ServerConfig {
        let mut info = ServerConfig::default();
        info.server_info = Implementation::new("weather", "1.0.0");
        info.capabilities = ServerCapabilities::builder().enable_tools().build();
        info
    }
}
```

**Two channels.** Successful calls end in the helper `dual_channel_result(text, structured)`, which places readable text in `content` and JSON that matches the output schema in `structured_content`.

**The array case.** `get_alerts` returns a list of alerts as a top-level JSON array, a shape that revision 2026-07-28 is the first to allow. A state without alerts is a normal outcome, so the structured content is an empty array and the text says so:

```rust
let text = if alerts.is_empty() {
    "No active alerts for this state.".to_string()
} else {
    alerts.iter().map(format_alert).collect::<Vec<_>>().join("\n---\n")
};
dual_channel_result(text, &alerts)
```

Here `format_alert` renders one alert as text. Fields that the weather service omits receive placeholders through `unwrap_or_else`: "Unknown" for event, area and severity, "No description available" for the description, and "No specific instructions provided" for the instructions.

**The object case.** `get_forecast` returns one `Forecast` object. It needs two lookups, because `{NWS_API_BASE}/points/{latitude},{longitude}` (where `NWS_API_BASE` is the weather service's base URL) supplies the forecast URL that the tool requests second. Only the next 5 periods are kept, through `.take(5)`, and their text is separated by `\n---\n`.